**Q: Which argument to `client.beta.agents.create` controls dynamic workflows in the Python SDK, and does it bring anything else along?**

The argument is `multiagent`. Passing `multiagent={"type": "multiagent_20261001", "workflows": {"type": "enabled"}}` gives a Claude Managed Agents agent dynamic workflows, meaning programs it writes to run many agents in the background. Something else does come along: this type enables delegation to subagents by default. To limit the agent to workflows, disable `subagents` explicitly:

```python
agent = client.beta.agents.create(
    name="Contract Reviewer",
    model="claude-opus-5-6",
    multiagent={
        "type": "multiagent_20261001",
        "workflows": {"type": "enabled"},
        "subagents": {"type": "disabled"},
    },
)
```

Drop the `subagents` line if you want both capabilities. Managed Agents is in beta under the header `managed-agents-2026-04-01`, and Amazon Bedrock doesn't accept this `multiagent` type.